"The schema was refused, yet nothing left the machine." That bug report comes from a ski-rental booking team whose Java service asks Claude for typed equipment recommendations. Their network trace shows no call to the Claude API, so they wonder who did the refusing.

The Claude Java SDK did. Structured outputs, which shape Claude's response with a JSON schema, support a subset of the JSON Schema language, and a Java schema meets two checks. The local one happens inside `outputConfig(Class<T>)`, which validates the schema derived from the class without sending a request. The remote one is run by the API once a request reaches it.

The two checks can disagree. On an outdated SDK version, local validation might turn down a schema that remote validation accepts, so the team should look at which SDK version the service runs.